**The `case` filter in a Claude Code build-phase hook**

A `case` statement on the edited path limits a Claude Code hook to the files it is meant to check. In Claude Academy's example hook `api-policy.sh`, where `$file` holds the edited file's path, Python files under `claims-api/routes/` fall through to the policy check and every other path exits 0 at once. The leading `*/` in the pattern lets it match an endpoint file in the repo or in a worktree.

```bash
case "$file" in
  */claims-api/routes/*.py) ;;   # an endpoint
  *) exit 0 ;;                   # not an endpoint
esac
```